Streaming with `thinking.display` set to `"updates"` delivers progress updates, the short notes that Claude writes between tool calls, and they don't always arrive right away. On supported models such as Claude Opus 5.6, a pause of several seconds ahead of an update is normal. An interface that shows the notes as a status line should expect that gap. The display setting is in beta on the Messages API, and each request must send `thinking-display-updates-2026-08-18`.